**Four company statements on Claude in Microsoft Foundry, compared**

Anthropic's announcement that Claude models had become generally available in Microsoft Foundry, hosted on Azure, carried four statements from other organizations. Each stressed something different, and each claim belongs to the organization that made it.

| Organization | What it described | Main claim |
|---|---|---|
| NVIDIA | It uses autonomous AI agents every day. | With Claude in Foundry running on NVIDIA GB300 GPUs, more organizations can run advanced, specialized agents with the performance, scale and security needed for production. |
| Bolt | It runs Claude models on Azure for enterprise customers. | It gained the sustained throughput and reliability those customers expect. |
| A customer in the nuclear field | It carried out a safety analysis. | Work that would have taken 200 human days was compressed into a single day. |
| Momentic | It runs through an interface to check tests that customers write in plain English. | It serves millions of tokens per minute on Azure Foundry. |

Two of the four gave quantities, and they measure different things. The nuclear customer's figure is time saved on one analysis, while Momentic's is serving volume. NVIDIA's statement is the only one that names hardware. Bolt tied its claim to a market, saying frontier model quality together with enterprise-grade infrastructure is what makes Bolt viable for the Fortune 500. Momentic alone singled out a model family, saying it found Claude Opus especially suited to verifying that everything works before a release ships; it did not give a version number.